During a code review for a city parks reservation bot, a new hire points at one line in a tool definition and asks what it changes. The author's comment says it "locks the tool to scripts," and the reviewer doubts that.

```json
"allowed_callers": ["code_execution_20260120"]
```

This field belongs to programmatic tool calling on the Claude API, which lets Claude call tools from code and needs the code execution tool at `code_execution_20260120` or later. It has two effects. First, it controls how the tool is presented to Claude. Second, the API validates it against the request's `tool_choice` setting, so the two should be reviewed together.

The comment overstates things. The bot's model, `claude-opus-5-6`, is strongly guided to respect the field, but the API does not block direct calls with it. The bot should still handle a direct `tool_use` and must not treat the field as a security boundary.